A sports-club scheduling tool runs its agent through Amazon Bedrock, and its developer has faked a typing effect with a timer that reveals finished text slowly. She assumes that real incremental output needs a different cloud or a particular model.

Neither move is needed. Event deltas, which render an agent's response text as a live preview while the model is still generating, come through the Claude Managed Agents API in beta for all models. The status is the same beta on four platforms: the Claude API, Amazon Bedrock, Claude Platform on AWS, and Claude Models on Google Cloud (Anthropic managed).

To replace the timer, send the beta header `managed-agents-2026-04-01` and add `event_deltas[]` with the value `agent.message` to the stream connection. Previews are best effort, so the buffered `agent.message` remains the text to keep.